The municipal library network in a mid-sized city inherited its help desk software from a previous contractor, and nobody knows much about it. A new developer has been asked to have Claude sort patrons' tickets about holds, fines and e-book logins. She has started ranking integration designs by their merits on a whiteboard.

She should first look at what the help desk can do, because the choice between push-based and pull-based Claude ticket routing depends on what APIs the support ticketing system provides.

Push-based routing relies on the ticket system sending a webhook event to her routing service, and she must expose a public endpoint for it. Pull-based routing relies on her code fetching the latest tickets on a schedule. Once she knows which of these the inherited software supports, the trade-offs matter: push is more web-scalable, and pull is easier to implement.